While writing a typed parser for his fintech startup's capacity tool, Kwame assumed that every Claude cap belongs to a family of models. The parser broke on the first entry that concerned file handling.

He is reading List Organization Rate Limits, `GET /v1/organizations/rate_limits` in the Claude API's beta organization API. In each `BetaOrganizationRateLimit` entry, the `group` field identifies the rate-limit group that the entry's limits apply to, and it can be any of six objects:

- `BetaOrganizationRateLimitModelGroup`
- `BetaOrganizationRateLimitBatchGroup`
- `BetaOrganizationRateLimitTokenCountGroup`
- `BetaOrganizationRateLimitFilesGroup`
- `BetaOrganizationRateLimitSkillsGroup`
- `BetaOrganizationRateLimitWebSearchGroup`

Kwame's parser needs to treat `group` as a choice among those six. A model-family entry has `group.type` set to `"model_group"`. If his tool really cares only about model families, he can add `group_type=model_group` to the request and receive just those entries.